Before opening a pull request, Nadia, a web developer at a library, likes to audit her pages for accessibility. She wants that audit on hand across many kinds of work, without it firing on every small edit.

In Claude Code, that calls for a standalone verification skill, one she invokes deliberately after the artifact exists. Delba de Oliveira's July 22, 2026 article says standalone suits cross-cutting checks that don't apply every time, such as a pre-commit security scan, a pre-PR accessibility audit, or license-header verification across a repo.

The cost is that each invocation is still a turn Nadia has to remember to take. If she finds herself running it after every change, that is the signal she has outgrown standalone. She should then embed it, so it fires inside the skill that produces the work, or chain it, so another skill calls it at its end.